The Claude Pro plan covers the Claude chat experience and does not include API usage through the Claude Console. A Pro subscription therefore doesn't pay for calls to the Claude API. Anyone who wants the enhanced Claude features of Pro and the API as well has to set up Console access, where API usage is paid for separately.